**Talking to Claude when typing is impractical**

A person doing chores, exercising or commuting often has attention to spare but no free hands for a keyboard. Someone rehearsing for an interview or an important conversation needs natural dialogue, and someone developing an idea may find that typing slows the thinking down. A person getting ready in the morning may want to hear what is coming up that day. For these situations Claude can listen to spoken prompts and answer aloud through an entire conversation. The feature that does this is called voice mode.